**My memory contains the text "@notes.md" instead of my notes**

*New to Anthropic's `ant` CLI. I passed `--content @notes.md` to a `beta:memory-stores:memories` command, and the filename itself got stored. I assumed `@` worked on every flag.*

It doesn't. On plain scalar flags (those taking a single string), `@path` is unreliable. Some send the path exactly as written, including `--content` on `beta:memory-stores:memories` and `--system` on `beta:agents`.

To fill such a field from a file, set it in a stdin body, where a quoted `@` string is replaced by the file's contents. This agent example keeps the other values as flags and loads only the system prompt through the body:

```sh
ant beta:agents create --name "Researcher" --model '{id: claude-sonnet-5-6}' <<'YAML'
system: "@./prompts/researcher.txt"
YAML
```

Apply the same pattern to the memory's content field.